The deal-tracker skill in Anthropic's investment-banking plugin (anthropics/financial-services) records six key dates for each deal at setup. They are the engagement date, CIM distribution, the IOI deadline, management meetings, the final bid deadline and the target close. CIM is the Confidential Information Memorandum, and IOI means indication of interest. These dates are collected in Step 1, Deal Setup, alongside fields such as client, stage and team.